# Worked example: changing the lifetime and scope of tokens from a federation rule

A team uses workload identity federation with the Claude API, so its pipeline exchanges an OIDC assertion for an OAuth access token minted by a federation rule. The team wants one-hour tokens with the `workspace:inference` scope and uses the beta Update Federation Rule endpoint.

The call needs an OAuth access token that has the `org:admin` scope, because Admin API keys are not accepted. An administrator runs `ant auth login --scope org:admin`. A token issued through a workload identity federation rule is the other permitted source.

```bash
curl https://api.anthropic.com/v1/organizations/federation_rules/$FEDERATION_RULE_ID \
    -H 'Content-Type: application/json' \
    -H 'anthropic-version: 2026-10-21' \
    -H "Authorization: Bearer $OAUTH_TOKEN" \
    -d '{"token_lifetime_seconds": 3600, "oauth_scope": "workspace:inference"}'
```

`oauth_scope` replaces the space-separated scopes granted on minted tokens. An OAuth caller can set `workspace:developer` or `workspace:inference`, and can manage rules that have one of those scopes. Setting another scope, such as `org:admin`, or managing a rule that has one, may require a Console session.

`token_lifetime_seconds` accepts 60 to 86400, so 3600 is valid. The configured value is not always what a token gets, since minted tokens are capped at `max(60, min(this value, 2 × remaining assertion validity))` seconds:

| Remaining assertion validity | Doubled | Cap with 3600 configured |
|---|---|---|
| 3000 s | 6000 | 3600 s |
| 600 s | 1200 | 1200 s |
| 20 s | 40 | 60 s |

In the second row the assertion limits the token to 20 minutes, and raising the parameter further would change nothing. In the third row the floor of 60 seconds applies.